An `ant__` custom tool that is already stored on a Claude Managed Agents agent blocks two operations. Custom tools are the ones your application executes, and their names can't start with `ant__`. A new session that would run with such a tool is refused with a 400. The agent also accepts just one kind of update, one that includes `tools` and leaves the `ant__` tool out. Because updates replace `tools`, resend the other custom tools with their `permission_policy`, or the policy silently resets to the default.